**Q: I'd like to tag our Managed Agents agents with a few labels of our own in Terraform. Is there a field for that, and how much can it hold?**

Yes, the `metadata` argument of the `anthropic_beta_agent` resource in the Anthropic Terraform provider holds arbitrary key-value data. It is optional and typed as a map of strings. Three limits apply: the map can contain at most 16 pairs, each key can be up to 64 characters long, and each value can be up to 512 characters long. The provider's documented example sets one pair:

```terraform
metadata = { foo = "bar" }
```